Stronger isolation than a shared working directory gives is the reason to move self-hosted Claude Managed Agents (beta) sessions out of the worker process. If each session should start on a fresh filesystem, run within resource limits, or get its own network controls, have a poller start a fresh sandbox for every claimed session. This is the sandbox-per-session pattern, and teams on Kubernetes can use its Helm chart.